An engineer reads that Claude Opus 5.5 with Claude Sonnet 5.5 subagents cost about a third less on Anthropic's defect-search benchmark, and is tempted to budget for the same saving. The result may differ if the engineer's tasks split less cleanly, produce longer transcripts, or escalate at another rate. Later model releases and price changes shift it as well, because Anthropic's measurements reflect the list prices in force when they were taken.